**Q: We're rolling out Claude Enterprise and I want early momentum. What single change tends to pay off fast?**

Enable a first connector for a group. A connector links Claude to another application, such as a drive, wiki or ticket tracker, and turning one on for a group counts among the higher-leverage moves in a Claude Enterprise rollout. The reason is practical: a team that has a tool connected early works with live context from its first day, without pasting or uploading material, and that can drive early adoption. Keep in mind that the same reach carries risk, so the connector still has to pass the organization gate and the role gate, and by default each member connects their own account.